`voice:pushToTalk` is the keybinding action behind voice dictation in the Claude Code CLI, the feature that transcribes speech into the prompt input. The action lives in the `Chat` context, and its default key is `Space`. Both dictation modes share this one binding: hold mode, where you keep the key down while speaking, and tap mode, where one press starts recording and a second press stops it. To assign a different key, edit `~/.claude/keybindings.json`.